Rust code that asks Claude about an uploaded PDF needs a different block constructor once the uploaded file is a photo. The file is still sent with `client.files().upload(upload).await?` in the Anthropic Rust SDK, and the message still points at the Files API file by ID. What changes is the content block: `DocumentBlockParam::from_file_id` is for documents such as PDFs, while an image is referenced with `ImageBlockParam::from_file_id`.